**Q: We're behind the Claude apps gateway and have telemetry off. That rules out `/auto-mode-setup` in Claude Code, correct?**

No, neither condition rules it out. According to Anthropic's Claude changelog, `/auto-mode-setup` works behind the Claude apps gateway, and it works with telemetry turned off. The changelog lists these alongside three cloud platforms where the command also works: sessions on Amazon Bedrock, Google Cloud, and Microsoft Foundry.

`/auto-mode-setup` is Claude Code's guided setup for teaching auto mode about your environment. It reads your project and your recent sessions in that project, then proposes `autoMode.environment` entries describing the repos, buckets, and domains you trust. You don't need to turn telemetry back on to use it.